The JobTech Alliance team is a Prosper Global team in Kenya whose members do not come from a software engineering background. They built their own MCP server to query a SQL database of a million rows. Nayid Orozco, who runs the humanitarian organization's Claude deployment, cited this to Anthropic as an example of work that was not realistic before, calling it the kind of technical capability that used to require dedicated engineering support.